A two-person studio sells a seating chart tool for wedding planners. The founders dread maintaining a separate version of their interactive screen for each AI assistant that their customers use.

MCP Apps is aimed at that problem. It is the official extension for interactive user interfaces over the Model Context Protocol (MCP), designed so that apps run safely and consistently across independent hosts, the applications that run them. Among the MCP Apps Working Group's success criteria are that MCP Apps can run unmodified across multiple major hosts and that MCP Apps is the standard UI layer of the agentic web. These are the measures that the group holds itself to, so the founders should read them as goals. They can build with the `@modelcontextprotocol/ext-apps` SDK, remembering that each host still controls its own user experience and visual design.